**I've built rule systems before. What exactly is the component that issues verdicts in the Claude content moderation cookbook, and can I see why it rejected something?**

It is a rule engine of about 200 lines of plain Python that makes no model calls. In Anthropic's "Content policy enforcement with Claude" cookbook, the engine takes the typed fields that Claude extracted from a submission, applies the rules to them, and produces the verdict. Along with the verdict comes a trace showing which rules fired and why, so you can see the reason for a rejection. The cookbook sums up its behavior as "Same inputs, same verdict, every time."